**Q: A colleague told me Anthropic's comps skill treats EV/Revenue as the multiple that stays steadiest from one industry to another. Is that what it says?**

Your colleague has the wrong multiple. The comps-analysis skill in Anthropic's financial-services repository says EV/Revenue (enterprise value divided by revenue) "varies widely by industry" and is typically 0.5-20x. The multiple it calls "fairly consistent across industries" is EV/EBITDA (enterprise value divided by earnings before interest, taxes, depreciation and amortization), typically 8-25x. It also gives a range for P/E, the price-to-earnings ratio: typically 10-50x, depending on growth rate. The skill offers these three typical ranges as a sanity check on whether the valuation multiples in a comparable company analysis are reasonable.